**Is there a Claude plugin for people who run their agents on AWS?**

Yes. AWS Agents is a plugin listed in the Claude plugin marketplace, at claude.com/marketplace/plugins/aws-agents. Its listing states the purpose in one sentence: "Build, deploy, and operate AI agents on AWS." The plugin consists of skills that span those three stages. They cover scaffolding agents with Amazon Bedrock AgentCore, connecting tools, memory, policies, evaluation, debugging and production hardening. A team can therefore use the one plugin for the initial setup of an agent as well as for the later work of running it.